**Who and what drove last month's costs**

A division chief asks her Claude for Government administrator a pointed question: did November's spending come from a few heavy users, from one product, or from one model? The administrator's plan is to email every team lead and ask for estimates.

The **Breakdown** tab answers this directly. Release 2026.12.16.1 added it, in beta, to an organization's **Analytics** page. The tab shows usage and estimated spend by member, by product, or by model.

The administrator opens the organization's **Analytics** page, goes to **Breakdown**, and looks at November by member, then by product, then by model. Two limits belong in the reply to the chief. The tab shows up to 31 days at a time, so a full quarter takes several views, and the spend figures are estimates from a beta feature.